Lucía maintains a mobile app repository. One tool server that teammates keep connecting to Claude Code points at a retired staging system and returns confusing results. Separately, the integrations she set up on claude.ai show up in her coding sessions, where she has no use for them.

For the retired server, Claude Code offers `deniedMcpServers`, which blocks specific MCP (Model Context Protocol) servers. A server can be identified by its URL, its command, or its name. For the unwanted integrations, `disableClaudeAiConnectors` turns off claude.ai connectors so that Claude Code doesn't fetch them.

Neither key requires an administrator, because both can go in any settings file: user, project, local, or managed. Lucía adds `deniedMcpServers` to the project's `.claude/settings.json` and puts `disableClaudeAiConnectors` in her user file, `~/.claude/settings.json`.